**Q: I've tweaked my Claude Managed Agents agent a bunch of times this week, and I figured the earlier configurations were gone for good once I updated. Is there any history, or should I have been saving copies myself?**

The history exists. Each update to a Managed Agents agent produces a new version, and every historical version stays queryable. In the Anthropic Python SDK, list them with `client.beta.agents.versions.list`, giving the agent's ID as the `agent_id` keyword argument:

```python
versions = client.beta.agents.versions.list(agent_id=agent.id)
print(f"agent has {len(versions.data)} versions")
```

The versions arrive in the response's `.data` attribute, so `len(versions.data)` counts the versions returned. Note the difference in call style: `versions.list` takes `agent_id=`, while `client.beta.agents.update` takes the agent ID positionally.